The backend of a wedding-planning app has to turn guest lists into Excel seating sheets and also follow the company's own table-assignment method. Its developer has sketched two separate code paths, one for Anthropic's document abilities and one for the in-house method. One path is enough.

Agent Skills are packages of instructions and resources that Claude loads when relevant, and the Claude API supports two kinds: pre-built Skills from Anthropic, such as `xlsx`, and custom Skills uploaded through the `/v1/skills` endpoints. Both are used identically. In the Messages API request, for instance to `claude-sonnet-5-6`, each Skill gets an entry in `container.skills` giving its `type` and `skill_id`.

There is one prerequisite. The request must include the code execution tool, because Skills run inside that tool's container. The container has no network access and allows no runtime package installation.